To see when a Claude Design template or design system became discoverable by everyone in its organization, filter the Compliance API's activity list (`GET /v1/compliance/activities`) on `design_project_published`. The opposite step, which takes the template or design system out of the organization's shared gallery, has its own activity type: `design_project_unpublished`.

```
GET /v1/compliance/activities?activity_types[]=design_project_unpublished
```